The agent behind a novel-writing assistant remembers characters, places and plot in one ever-growing text file. By chapter thirty that file is approaching 100KB, and the developer wonders how far it can grow.

In Claude Managed Agents (beta), a memory store is workspace-scoped memory that persists across sessions, and it holds memories. A memory is an individual text document of at most 100KB. Each one sits at a `path` and has an ID of the form `mem_...`.

Because the limit applies to each memory, the story notes should be split into several documents, such as one per character and one per location, each at its own `path`. New documents are created with `POST /v1/memory_stores/{memory_store_id}/memories`. Later edits address a document by its `mem_...` ID through `POST /v1/memory_stores/{memory_store_id}/memories/{memory_id}`. Both calls use the beta header `agent-memory-2026-07-22`.